**What does /performance-review do?**

/performance-review is a skill that ships with the Human Resources plugin for Claude Cowork. It structures a performance review, and it comes with templates for three pieces of the cycle: a self-assessment, a manager review and calibration prep.

Treat it as a starting point. If you administer reviews and want managers to follow your company's own framework, rating definitions and template, you can ask Claude to build a separate custom skill, such as /manager-review, from those documents. Building the custom skill does not require the plugin, so you can do it even when your admin manages plugins and the Human Resources plugin isn't available to you yet.